**After an attestation ends, what should the response show?**

Once your newest stored activity says `cleared` or `lapsed`, you would expect the Compliance API's Security posture endpoint to show no attestation, and the same holds for a control with nothing stored. Check one exception for `cleared` or no activity: `failed` status with a `null` `current_value` does not qualify. A lapsed Accepted risk (`accepted_risk`) has a second acceptable form, an attestation at the earlier activity's time whose `state` is `check_passing` or `setting_changed`. The daily check's decision table calls each of these a Match.